**We're on the Claude Team plan with Okta. I assume we need to check for the SSO/SCIM email mismatch too?**

No, that scenario doesn't apply to you. The mismatch happens when Okta's SCIM provisioning (the process that creates seats in Claude) sends one email value and the single sign-on (SSO) login sends a different one. Team plans don't have SCIM provisioning, so there is no SCIM-provisioned email for the SSO email to disagree with.

The Okta SSO/SCIM email mismatch affects Claude Enterprise plans and Console organizations that use SCIM provisioning. Admins of those organizations should check that the SCIM and SSO mappings in Okta reference the same field.